`thread.messages` holds the earlier content of a resumed turn on an Anthropic Ruby SDK message thread, the beta helper that keeps a conversation on the server. A call that resumes an earlier call's reply returns only the rest of the turn. Everything produced before the stop, including any tool calls that still need an answer, has to be read from `thread.messages`.

```ruby
rest = thread.send_message # only the remainder of the turn
thread.messages            # earlier content and tool calls
```